Before approving changes to Claude API resources, you may want to see exactly which fields differ. Typing `d` for details displays a field-by-field diff for every update and the fields of every resource about to be created. That choice is offered at `Apply these changes? (y)es / (n)o / (d)etails`, below a plan naming the credentials, host, organization, workspace, and per-file action. The prompt comes from `ant apply` in an interactive terminal, with `ant` CLI 1.30.0 or newer.